Your own sandbox URL or favorite test data matters in one project and to one person, so it fits neither the team's shared project instructions nor your preferences for all projects. Claude Code has a scope for exactly this overlap of personal and project-specific. Put such details in `./CLAUDE.local.md`, known as local instructions, and list that file in `.gitignore`.